`authorization_token` can be left out when a public GitHub repository is mounted in a Claude Managed Agents session. The Anthropic CLI (`ant`) added support for this in version 1.32.0, released on 2026-09-10, and the change was stated for public repositories only. The same version added auto mode tool permissions for Managed Agents.